`generating:` is the argument of `session.respond(to:generating:)` that names the Swift type Claude should return. In Claude for Foundation Models (beta Swift package, OS 27 betas), the type is annotated with `@Generable`, its fields are described with `@Guide(description:)`, and the value comes back in `response.content` through Claude's structured outputs. The selected model's capabilities must include structured output.

```swift
@Generable
struct Trip {
  @Guide(description: "Destination city") var destination: String
  @Guide(description: "Length in days") var days: Int
}

let response = try await session.respond(to: "Plan a trip to Tokyo.", generating: Trip.self)
print(response.content.destination)
```